# Listing RBAC Roles with the Anthropic Terraform provider

The Anthropic Terraform provider manages an Anthropic organization and its Claude Managed Agents resources as code. It is in public beta, and Anthropic warns that breaking changes may require updates to a configuration. `terraform init` installs it from the Terraform Registry for any configuration that uses `source = "anthropics/anthropic"`, which is its only official source address.

In Terraform, a data source reads information into a configuration. One of this provider's data sources is `anthropic_beta_rbac_roles`, which returns RBAC (role-based access control) Roles. The roles arrive in `items`, a read-only attribute list.

## The argument

The data source takes a single argument, and it is optional. `max_items` is a Number that sets the maximum number of items to fetch. Leaving it unset fetches all items, and setting it to 0 does the same.

## The shape of an item

Every entry in `items` describes one RBAC Role through five read-only attributes:

| Attribute | Type | Meaning |
|---|---|---|
| `created_at` | String | RFC 3339 datetime at which the RBAC Role was created |
| `display_name` | String | Name of the RBAC Role |
| `id` | String | ID of the RBAC Role |
| `source` | Attributes | Whether the RBAC Role is built-in or custom |
| `updated_at` | String | RFC 3339 datetime at which the RBAC Role was last updated |

Four of the five are plain strings, and two of those strings, `created_at` and `updated_at`, are timestamps in the RFC 3339 format. Only `source` has a nested schema of its own. Because `items` and everything inside it are read-only, `max_items` is the only part of the schema that a configuration sets.